Requesting schema-shaped JSON from Claude with an OpenAI SDK has one accepted form in Anthropic's compatibility layer: a `json_schema` value with `strict: true` in the `response_format` field. Alternatives such as `text` or `json_object` fail with a 400 error, and the schema is subject to the structured outputs JSON Schema limitations. Explanatory text should go in a `description` within `schema`, because the outer `response_format.json_schema.description` is disregarded.